For the lowest cost and fastest turnaround from Claude Code Review, an Owner or Claude Ship admin chooses the lighter pass, named Quick. When thoroughness matters more than time or spend, the choice is the slowest and most expensive review level, named Deep. An organization that never changes the setting gets the middle option, which weighs depth against speed and cost and is called Standard.